**Q: I'm moving off a team and will lose access to one of its GitHub repositories. I added that repo to a Claude project months ago. Will my chats vanish, or do I keep a copy of the code?**

Neither happens. Once your access to the repository ends, you can't view its contents anymore in the Claude projects where it was added through the GitHub integration, and the repository preview is removed. So the project doesn't act as a lasting copy you can browse. Your conversation history is treated differently: it remains, and the chats you had in that project aren't taken away.